**Incident review: a pilot in which nobody could link**

This illustrative review concerns an app that uses linked billing in Claude Platform OAuth. The feature is a Beta Service: prerelease software under the developer's agreement with Anthropic, such as the Commercial Terms of Service, and the Service Specific Terms. Endpoints, parameters and behavior can change during the beta, and it might not be suitable for production use.

**What happened.** Five pilot customers tried to link their Claude organizations. Every redirect carried `error=access_denied` with the app's `state` value, and every `error_description` read `the user declined the request`. The team took that literally and emailed the customers to ask why they had refused.

**Why the reading was wrong.** That description is identical for Cancel, for an approval page with no organization to offer, and for both setup mistakes below. It can't distinguish them.

**First cause.** The app's **Who can link** setting read "only" after the team's organization name, and nobody can link an app in that state. The team opened the **Settings** tab, selected **Any Claude user** and clicked **Save changes**.

**Second cause.** One customer still came back with `access_denied`. The app wasn't live, she wasn't on its **Test users** list, and she had clicked the button that returns to the app. Adding her as a test user fixed it. Publishing the app would also have worked.

**Changes adopted.**
1. Check those two app settings before contacting anyone.
2. Tell the person that linking didn't complete, and don't assume a decline.
3. Ask them to check their signed-in Claude account and their role in the organization.
4. If the description reads `the request cannot be approved for this organization`, ask them to select a different organization.
5. Start every retry with a new pushed authorization request.